The `system` parameter is how a Messages API request supplies a system prompt to Claude. The Text Completions API handles it differently: the system prompt is written into the prompt text itself, ahead of the first `\n\nHuman:` turn.

```
"You are a support agent.\n\nHuman: Where is my order?\n\nAssistant:"
```

In that Text Completions prompt, "You are a support agent." is the system prompt. Both placements come from the evaluation answers in the Claude Cookbook guide "Retrieval augmented generation", published July 2, 2024.